# Which enterprise-managed steps carry a signed proof

Of the steps the MCP Inspector performs in enterprise-managed authorization, two never carry a signed proof: the login at the enterprise identity provider and the exchange of that login for an ID-JAG credential. Signing can begin at the next step, when the ID-JAG is redeemed at the resource authorization server, and the token from that redemption then travels with proofs. This happens when sender-constrained tokens are enabled for the MCP server, an experimental, off-by-default option named DPoP that the catalog file turns on like this:

```json
"oauth": { "dpop": true }
```